A Claude limit reset, which eligible plans are given occasionally to restore usage, can come with an expiry. If it goes unused, it expires on the day and time listed on the offer. For any limit reset that has an expiry, Claude shows the expiry date in Settings > Usage, the same page where the reset can be used.